**Matching a model ID against the resumption list**

Pausing a long response and finishing it with a resumption token depends on which model the request names. A request for `claude-haiku-5-5` qualifies, as does one for `claude-sonnet-5`, `claude-sonnet-5-5` or `claude-sonnet-5-6`. Among Opus models, `claude-opus-4-8`, `claude-opus-5`, `claude-opus-5-5` and `claude-opus-5-6` qualify. So do `claude-mythos-5`, `claude-mythos-5-1` and `claude-mythos-5-2`, plus `claude-fable-5`, `claude-fable-5-1` and `claude-fable-5-2`. These fourteen are the supported models for Resumable Messages, a beta feature of the Claude API.